**Data handling for images sent to Claude: metadata, training, deletion**

Data handling for Claude vision comes down to three points. Metadata from an image is neither received nor parsed by Claude models such as Claude Opus 5.6. Uploaded images are not used by Anthropic to train models. Uploaded images cannot be deleted either, with one exception: an image uploaded using the Files API, which returns a `file_id` for reuse across requests, can be deleted through that same API.